Tomás, a data engineer, runs Claude Code in auto mode, where a classifier reviews commands. He wants to teach it his own rules, and he would also like his old shell allow rules set aside so that the classifier does the reviewing.

Two keys cover this. `autoMode` adds his own allow and deny rules to the auto mode classifier. `autoMode.classifyAllShell` turns off the Bash and PowerShell rules in his `permissions.allow` while the classifier reviews commands.

Both keys have the scope `User or managed`. Tomás therefore puts them in his user file, `~/.claude/settings.json`, or his organization includes them in the managed settings it deploys. The repository's `.claude/settings.json` and `.claude/settings.local.json` are not places where either key can go.